A seed-catalog publisher wants its saved botanical-names agent used in two situations: when the editor agent checks a single new variety, and when a background job sweeps all 900 entries before printing.

Claude Managed Agents (beta, header `managed-agents-2026-04-01`) treats these as two routes with two lists. Direct delegation draws on `subagents.predefined_agents`. Dynamic workflows, programs that the agent writes to run many agents in the background, draw on `workflows.predefined_agents`. Adding an agent to one list does not add it to the other, so the names agent goes in both:

```python
multiagent={
    "type": "multiagent_20261001",
    "subagents": {
        "type": "enabled",
        "predefined_agents": [{"type": "agent", "id": names_agent.id}],
    },
    "workflows": {
        "type": "enabled",
        "predefined_agents": [{"type": "agent", "id": names_agent.id}],
    },
}
```

Entries take the same forms and obey the same rules in either list; each holds up to 20 unique agents, for example. Amazon Bedrock lacks the `multiagent_20261001` type.